People who keep their business email with Titan can make that account accessible to Claude, covering not only mail but also their calendar, their tasks and their contacts. The connection between Claude and the Titan business email account is provided by an integration called Titan MCP. In the Claude marketplace, that integration is offered as a plugin under the name Titan Email.